Months ago, Elena added an extra beta header value to one Terraform-managed note at her edtech startup. The API no longer accepts that value, and she needs to clean it up.

The note is an `anthropic_beta_memory` resource of the Anthropic Terraform provider, a text document in a memory store. The resource always sends `agent-memory-2026-07-22` in the `anthropic-beta` header. Its optional `betas` argument, a list of strings, adds further values on top of that one and on top of the provider's own `betas`. When the API stops accepting a value, the fix is to correct the list and then run:

```shell
terraform apply -refresh=false
```

Elena's note will not be re-created by this edit: changing only the `betas` list updates the resource in place.